**A long job and a laptop that has to go in the bag**

Priya, a market researcher, leaves her laptop propped open on the train because she fears a half-finished competitor summary will stop if the lid shuts. With Claude Cowork, available on paid Claude plans, she can close it. Cowork runs tasks in the cloud: Claude's work happens on Anthropic's servers, in an isolated environment, and the session and its files are saved to her Claude account. The summary keeps progressing while the laptop is shut, and she can open that same session from another surface, such as the web at claude.ai or the Claude mobile app where her plan includes them. One exception applies. If the task needs a local file, her browser, or her computer, Claude reaches those through the Claude Desktop app, which must stay open.